A coffee importer's analyst agent already looks up green bean prices with web search and tabulates them with code execution. Buyers want it to remember, from one conversation to the next, which origins they ruled out. The developer worries that adding this will alter the two tools that work well today.

On Claude Platform, the memory tool is simply listed in the same `tools` array:

```json
{
  "tools": [
    { "type": "web_search_20260209", "name": "web_search" },
    { "type": "code_execution_20260521", "name": "code_execution" },
    { "type": "memory_20250818", "name": "memory" }
  ]
}
```

This is the long-running agent pattern: memory persists state across conversations while the other tools do the work. Memory is orthogonal to them, meaning it doesn't change how search or code execution behave, and it can sit beside any other tools.